A refusal from one Claude model need not be the end of a request, because Claude Platform lets another model step in and take it over. The model in that role is called a fallback model. In Anthropic's Python SDK example for fast mode, for instance, a request sent to `claude-opus-5-5` goes to `claude-opus-4-8` if it is refused. To learn which models are able to fill the role, look them up in Anthropic's reference titled "Fallback models."